Ravi, a QA engineer for a weather assistant, keeps four separate JSON fixtures for measuring prompt size, one per cloud, and they keep drifting apart. One template is enough. The body for Claude's beta count_tokens endpoint has the same shape on Amazon Bedrock, Claude Platform on AWS, Google Cloud (Anthropic managed) and Microsoft Foundry:

```json
{
  "messages": [{"content": "Hello, world", "role": "user"}],
  "model": "claude-opus-5-5",
  "system": [{"text": "Today's date is 2024-06-01.", "type": "text"}],
  "thinking": {"type": "adaptive"},
  "tools": [{
    "name": "name",
    "input_schema": {
      "type": "object",
      "properties": {"location": {"type": "string"}},
      "required": ["location"]
    }
  }]
}
```

It holds `messages`, `model`, a `system` array of text blocks, adaptive `thinking`, and `tools` entries that each have a `name` and an `input_schema`, the JSON schema for the tool's input. Ravi varies one value inside it: on Amazon Bedrock the model is `anthropic.claude-opus-5-5`. URLs and authentication are set per platform, outside the body.